# Choosing an Auth Model for Zoom Whiteboard MCP: A Decision Guide

The Zoom plugin is a partner-built Claude plugin in the anthropics/knowledge-work-plugins repository on GitHub. One of its references deals with authentication and identifiers for Zoom Whiteboard MCP, the Model Context Protocol (MCP) server for Zoom whiteboards. That guidance applies to two endpoints:

- `https://mcp-us.zoom.us/mcp/whiteboard/streamable`
- `https://mcp-us.zoom.us/mcp/whiteboard/sse`

An app has two authentication models to weigh: user OAuth and Server-to-Server (S2S) OAuth.

**If you have no commitment to either model yet,** begin with user OAuth. The plugin's reference recommends trying it first, and it reports that user OAuth carrying Whiteboard scopes was the path verified to work for two tools, `list_whiteboards` and `get_a_whiteboard`.

**If your app already uses S2S OAuth,** separate what has been shown from what has not. An S2S token can get to the Whiteboard MCP gateway and can finish protocol discovery by way of `tools/list`, the call that lists the server's tools. Whether the Whiteboard read tools will then execute is a different question, and the reference says it must be validated separately for your app.

**If you want to depend on S2S OAuth,** meet the reference's condition beforehand. Confirm that the app can mint tokens with the required Whiteboard scopes and that it can execute tools with them. Rely on S2S only once both are confirmed.

| Model | What the reference reports | Advice |
|---|---|---|
| User OAuth | Verified working for `list_whiteboards` and `get_a_whiteboard` | Use first |
| S2S OAuth | Reaches the gateway and completes `tools/list` | Rely on it only after confirming minting and execution |